**Worked example: one prompt, one investment memo**

An analyst at a Claude Enterprise customer needs an initial memo on CloudBridge Technologies (ticker: CLDG) for next week's investment committee (IC) meeting. She has set up two connectors, which link Claude to data providers and may require existing subscriptions or licenses: Daloopa for SEC filings and fundamental data, and S&P Global for market intelligence and competitor analysis.

Her prompt has to tell Claude three things: the company, the metrics that drive the decision, and the format of the deliverable. She names the company and the meeting first, then writes three blocks.

*Data.* Each pull names its platform. From Daloopa she requests revenue, operating margins and free cash flow for the last 12 quarters, plus segment revenue breakdowns. From Kensho she requests the competitors that CloudBridge lists in its SEC filings, with their revenue growth and margins.

*Analysis.* She lists the calculations: cloud platform segment growth versus company growth, free cash flow conversion rate, year-over-year margins, a competitor benchmark, and customer concentration risks.

*Deliverable.* She asks for a Word memo with IC-ready formatting and six sections: executive summary with recommendation, business overview, financial performance, competitive positioning, valuation assessment, and key risks.

This level of detail matters because Claude can reach a vast amount of financial data once several tools are connected. A prompt lacking specific references may bring back more than she needs or skip a critical metric.

Claude then pulls the data, calculates growth rates and margins, compares the competitors and generates the Word document in that same conversation, so she skips the tab-switching, spreadsheet copying and manual formatting.